**Q: I've just gone through the professor interview for our law clinic with the claude-for-legal plugin. Where do all my answers end up, and does anything else actually read them?**

The legal-clinic cold-start-interview skill tells Claude to write the clinic context to this file:

```
~/.claude/plugins/config/claude-for-legal/legal-clinic/CLAUDE.md
```

That file includes the sections `## Who's using this` and `## Available integrations`. It is read widely within the plugin. Every other legal-clinic skill that runs afterward draws on it, and so does every student who onboards with `/ramp`. The purpose is for all of them to work from the same understanding of how your particular clinic operates, set up once by the supervising professor.